Support agents at a travel company complain that Claude's answers in their Slack workspace run too long. Their admin, Kenji, wants to fix this from a terminal and make sure Claude is turned on there at the same time.

One call to the Claude API's beta Update Slack Workspace endpoint stores both Claude Tag settings. He sets `$ID` to the workspace's identifier, which starts with `slws_`, and `$ANTHROPIC_API_KEY` to his key, then runs:

```bash
curl https://api.anthropic.com/v1/organizations/claude_tag/slack_workspaces/$ID \
    -H 'Content-Type: application/json' \
    -H 'anthropic-version: 2026-10-21' \
    -H 'anthropic-beta: experimental-claude-tag-2026-10-21' \
    -H "Authorization: Bearer $ANTHROPIC_API_KEY" \
    -d '{
          "settings": {
            "enabled": true,
            "instructions": "Keep replies short."
          }
        }'
```

The request changes `enabled` and `instructions` and leaves every other setting untouched. Should either value be refused, neither is stored.